**Q: How would a Claude Code hook write events into a database?**

One sample appears in the plugin-dev plugin's hook-development skill, in its advanced reference file (`references/advanced.md` in `anthropics/claude-plugins-official`). The script captures the hook's input from stdin and runs `psql "$DATABASE_URL" -c` with an INSERT statement. The row goes into a table named `hook_logs` with two columns, `event` and `data`. The event value is the fixed string 'PreToolUse', and the data value is the raw hook input, unparsed. Error output from `psql` is discarded with `2>/dev/null`, and the script finishes with exit 0 whatever the insert's outcome.

```bash
#!/bin/bash
input=$(cat)

# Log to database
psql "$DATABASE_URL" -c "INSERT INTO hook_logs (event, data) VALUES ('PreToolUse', '$input')" \
  2>/dev/null

exit 0
```